**Briefing: the Sankey Diagram Maker plugin in the Claude marketplace**

**What it is.** Sankey Diagram Maker is a plugin listed in the Claude marketplace on claude.com. It shows where something comes from and where it goes in the form of a Sankey diagram, a chart whose bands are as wide as their amounts.

**Who makes it.** The developer is Pagespool. The plugin's developer tier in the marketplace is Verified, and the marketplace explains the label this way: "Verified plugins come from developers whose identity Anthropic has verified."

**What it contains.** Two components are included:

| Component | What the listing says about it |
|---|---|
| Pagespool for D3 | Connects to api.pagespool.com |
| sankey-diagram-maker | For use when someone wants to see where something comes from and where it goes, as a Sankey diagram or a flow chart of amounts |

**How the components differ.** The entry for Pagespool for D3 names an address, api.pagespool.com, as the place it connects to. The entry for sankey-diagram-maker names a kind of request instead, and it illustrates that request with a household budget followed from income to spending. That description covers two ways of putting the same wish: a person may want a Sankey diagram by name, or may want a flow chart of amounts.